Filling out an order form with a PDF Skill shows a chain of tool calls: Claude runs `cat /mnt/skills/pdf/SKILL.md`, finds a reference to a forms guide in those instructions, and follows it with `cat /mnt/skills/pdf/forms.md`. Had the instructions mentioned an executable script, Claude would run it through bash as well and get back its output alone. Reading the main file, reading what it references and running the scripts that it mentions is how Claude accesses the content of an Agent Skill on Claude Platform once the Skill is triggered.